At which point does Claude's model actually change when you customize it for a legal domain? After you have identified errors and curated a dataset, and before you move on to iterative improvement, you retrain the model on that dataset. Its weights and parameters shift, which helps it meet your domain's requirements and summarize documents to your standards. This third of four steps is called "perform fine-tuning," and Amazon Bedrock is presently the only place to run it.